A glance at the Argo CD dashboard shows a camping-gear rental company's new hire that someone has already deployed a link between Claude and the warehouse tools. The new hire is about to deploy another one for the repairs team.

The Helm setup steps for a Claude Enterprise MCP tunnel call the install `mcp-tunnel`, and reusing an existing install's name can replace the running stack. A different name that still contains `mcp-tunnel` is needed in these cases:

* A tunnel stack is already running in the `mcp-tunnel` namespace.
* With Argo CD, an Application or an earlier install's namespace has the name, unless you're reusing your files after a compromise.
* You want a different release name.

The new hire picks `mcp-tunnel-repairs`, leaves the existing install untouched, and uses the new name in every step and command for this install, including as the namespace.